After an update, a climbing gym's developer doesn't want to remember a timestamped project name every time he checks the containers behind the membership assistant. He was about to write a shell alias for it.

No alias is needed. The no-gap Docker Compose change for an MCP tunnel in Claude Enterprise moves the host to a second Compose project, and its last command saves the new name. Once the new project has passed its tool-call test, run this in the same shell and deployment directory, where `OLD` and `NEW` hold the project names:

```bash
docker compose -p "${OLD:?}" stop tunnel-client && docker compose -p "${OLD:?}" down &&
  sed -i."${NEW:?}" '/^COMPOSE_PROJECT_NAME=/d' .env && rm ".env.$NEW" &&
  printf '\nCOMPOSE_PROJECT_NAME=%s\n' "$NEW" >> .env && unset OLD NEW
```

It removes the first project, deletes any `COMPOSE_PROJECT_NAME` line from `.env`, appends one with the new name and unsets both variables. A plain `docker compose ps` then lists the new project's containers.